After adding blocked Microsoft Purview labels to Claude Desktop's local Microsoft 365 connector, an administrator at a media agency hears nothing from users and assumes success. A week later, a designer mentions that Claude summarized a deck carrying one of those labels.

A faulty `sensitivityLabels` list can fail in two ways. If the list itself isn't valid, the connector stays turned off until someone fixes it. If the list sits in the wrong place, or the field name is misspelled, nothing gets blocked and managed devices display no error. Since the connector kept working, the second case is the one she should check.

For either failure, the file to open is `main.log` in Claude Desktop's logs directory, which says what is wrong. The field belongs inside the Microsoft 365 entry in `managedMcpServers`, spelled exactly `sensitivityLabels`.